# Troubleshooting: getting an image into a Claude API message (Python)

**The request returns a 400 error when the image is sent by URL.**
Check how the address begins. The Claude API fetches an image from a public URL only when that URL starts with `https://`, and otherwise it returns a 400 error. A valid image block of this kind is:

```python
{
    "type": "image",
    "source": {
        "type": "url",
        "url": "https://platform.claude.com/docs/images/vision-example.jpg",
    },
}
```

**The image was never attached, because `content` is a string.**
When a message's `content` is a single string, the API reads all of it as text. To attach an image or a PDF, turn `content` into a list of two content blocks, one holding the file and one holding your question.

**The image has no public URL to give.**
The API can't fetch a picture that has no public address, but the picture can ride inside the request. A request is JSON, which is text, so the file must first be converted to base64, an encoding that writes any file as text. Open the file in `"rb"` mode, encode it, and decode the result to a string:

```python
import base64

with open("vision-example.jpg", "rb") as f:
    image_data = base64.standard_b64encode(f.read()).decode("utf-8")

content = [
    {
        "type": "image",
        "source": {
            "type": "base64",
            "media_type": "image/jpeg",
            "data": image_data,
        },
    },
    {"type": "text", "text": "How many birds are in this picture?"},
]
```

Set `media_type` to the image's format, which is `image/jpeg` for this file, and put the encoded string in `data`.